Starting a Ruby project for a Model Context Protocol (MCP) chatbot client takes a directory, a Gemfile, three gems and an empty main file. In Windows PowerShell, the MCP client tutorial for Ruby does this as follows:

```powershell
mkdir mcp-client
cd mcp-client
bundle init
bundle add anthropic dotenv mcp
new-item client.rb
```

The Gemfile comes from `bundle init`, and the gems are `anthropic`, `dotenv` and `mcp`. Users of macOS or Linux create the main file with `touch client.rb` instead of `new-item client.rb`.